# Design note: conformance testing and compliance scores for MCP SDKs

**Status.** This note describes SEP-1730 ("SDKs Tiering System"), the Standards Track proposal by Inna Harper and Felix Weinberger, created on 2025-10-29, that defines three support tiers for Model Context Protocol (MCP) SDKs with measurable criteria. The SEP is Final and records the accepted design only. For requirements in force after later protocol changes, consult the current MCP specification and its changelog.

**Method.** Every SDK must undergo conformance testing by protocol trace validation. Three parties take part: the SDK, a test suite and a validator.

1. The test suite executes a test scenario against the SDK.
2. The SDK sends back protocol messages.
3. The test suite submits that trace to the validator.
4. The validator returns a compliance report.
5. The test suite gives the SDK a pass/fail result.

**Scope.** Conformance testing is not the focus of SEP-1730, which defers the details to a separate Conformance Testing RFC. For the first version of tiering, each SDK has an example server, and simplified conformance tests run against it.

**Scoring.** Test results produce a percentage score, which can be shown as a badge such as "90% MCP Compliant".

| Tier | Compliance required |
| - | - |
| Tier 1 | 100% |
| Tier 2 | 80% |
| Tier 3 | No minimum |

**Timing at Tier 1.** Passing all conformance tests is paired with a deadline. A Tier 1 SDK must have new protocol features in place before the new spec version is released, and two weeks separate the Release Candidate from that release.